People who want to speak with Claude out loud are not restricted to a single language, since many languages are supported for spoken conversation. That support belongs to voice mode, a beta feature that every Claude plan includes. It can be opened on the web, in Claude Desktop, or in the iOS and Android apps, and it is built to work best from a phone.